**Stopping a compromised MCP tunnel on Docker Compose**

*The Owner just archived our Claude Enterprise MCP tunnel. What do I run on the Compose host, and is one command enough?*

With the tunnel archived, run this immediately in the install's deployment directory. It cuts open calls.

```bash
docker compose down -t 0
```

One command isn't enough if other projects come from the same deployment directory. You can see them with `docker compose ls -a`. Stop each by name:

```bash
docker compose -p <name> down -t 0
```

Running these before the archive would be a mistake, because an attacker's tunnel client could end up as the only one connected. If the saved log files haven't been copied to a safe system yet, copy them once the stack is down.